Scriptivox's listing in the Claude marketplace states that Claude never pays for anything through the plugin. When the user has connected with API credits, Claude can hand over a checkout link. The payment itself happens on that checkout page, and the user is the one who makes it.